The concatenation subskill of the clinical-trial-protocol skill, Step 5 in Anthropic's anthropics/healthcare repository, runs in five stages:

1. Verify prerequisites.
2. Concatenate the protocol section files.
3. Verify the complete protocol.
4. Update the metadata.
5. Display a completion summary.

A check comes both before the files are joined and after it, and the metadata is marked complete in the fourth stage.